**Why does the widget Claude made for my Android home screen say "This widget isn't available for this account"? Is it a bug?**

That notice means your plan doesn't include widgets. Home screen widgets made by Claude in the Claude app for Android are in beta on the Pro, Max and Ultra plans. Check one more thing when you see it: if the widget has a scheduled task, a recurring job Claude set up to supply content such as a morning digest, delete that task under Scheduled. A widget's scheduled task keeps running until it's deleted, and each run counts toward your usage limits.